A caterer's quoting tool must decide whether trays or individual plates come out cheaper for an event. The developer wants the smallest working Python call in which Claude reasons first and only the final recommendation gets printed.

The fitting feature is thinking on the Messages API, set to `{"type": "adaptive"}`:

```python
client = anthropic.Anthropic()

prompt = (
    "Trays cost $85 and feed 12. Plates cost $8 each. "
    "Which is cheaper for 70 guests, and by how much?"
)

response = client.messages.create(
    model="claude-opus-5-6",
    max_tokens=16000,
    thinking={"type": "adaptive"},
    messages=[{"role": "user", "content": prompt}],
)

for block in response.content:
    if block.type == "text":
        print(block.text)
```

The loop matters. A response from `claude-opus-5-6` can begin with a thinking block, so the first item in `response.content` isn't always the answer. Checking `block.type` picks out the recommendation wherever it sits. Thinking counts toward `max_tokens`, so the limit needs room for reasoning and answer together.